**Making your plugins available to other Claude Code users**

Suppose you have written a catalog of plugins and want colleagues to install from it and get your later changes once you push them. In Claude Code this step is called hosting a marketplace. You put your `marketplace.json` somewhere your users can reach, choosing among a GitHub repository, a repository on a different git host, a URL that serves the file, and a shared filesystem directory. Each user then runs `/plugin marketplace add` in the form that matches the host you picked.